**Q: A teammate wants read access to our vaults on Claude Platform on AWS so she can see which credentials exist. I'm hesitant, though. Wouldn't she be able to pull the actual secrets out?**

She wouldn't. The secret fields of a vault credential are write-only, and the read action, `aws-external-anthropic:GetVault`, never returns them. Granting it authorizes three routes:

```text
GET /v1/vaults/{id}
GET /v1/vaults/{id}/credentials
GET /v1/vaults/{id}/credentials/{id}
```

With those she can read a vault, view the credentials it contains, and read an individual credential, with the secret fields left out. To find vaults through `GET /v1/vaults`, she also needs `ListVaults`. Changing a credential is a different permission: creating, updating, archiving or deleting one requires `UpdateVault`.